An engineer on a code-review bot has compared two request bodies line by line. The refused request and its retry look identical, yet the Claude API insists that they don't match and rejects the token he attached.

That token belongs to fallback credit, the beta (`fallback-credit-2026-07-01`) that credits a retry for cache reads made by the model that refused. Redeeming it requires the retry to match the refused request, and betas count toward the match. A beta sent on only one of the two requests can fail the check with the same message as a body difference.

He should log both `anthropic-beta` headers and send the same betas on both requests. He should also check that no helper in the bot removed thinking blocks from the messages before the retry was sent.